**Putting the session's ID in an S3 address**

A caller can give each Claude Managed Agents session on Amazon Bedrock (beta) an S3 location named after its ID without filling in the ID. The service substitutes the ID at session creation. For a mounted folder (`s3_mount`), the placeholder stands as a folder name. For a copied file (`s3_object`), it may replace any name after the bucket, provided it is the whole name, so text cannot be added before or after it. The placeholder is `{session_id}`, typed literally in `s3_uri`.

```json
{"s3_uri": "s3://my-bucket/{session_id}/input.txt"}
```